Anthropic's prompt generator helps a developer guide Claude to generate high-quality prompts tailored to the developer's specific tasks. It became available in the Developer Console on May 10, 2024. Anthropic also published a blog post about the prompt generator with more information on the tool.